**Q: I'm writing the `composer.json` for a service that reaches Claude through cloud platforms. Do any of the PHP SDK's platform clients need extra packages?**

Two clients in the Anthropic PHP SDK require another package as a soft dependency, meaning a package that you need when you use that particular client:

- `Anthropic\Aws\Client`, for Claude Platform on AWS, requires `aws/aws-sdk-php`.
- `Anthropic\GoogleCloud\Client`, for Claude Models on Google Cloud (Anthropic managed), requires `google/auth`.

Both of these clients are in beta. Add the package for whichever one your service uses:

```bash
composer require "aws/aws-sdk-php"   # for Anthropic\Aws\Client
composer require "google/auth"       # for Anthropic\GoogleCloud\Client
```

A service that uses both of these clients needs both packages.